**Q: I always read `thread_not_found` as "the thread timed out." Is that the whole story when I'm sending late results from async tools?**

No. Expiry is one cause, but with message threads (a beta feature of the Messages API, header `message-threads-2026-08-12`) some threads simply don't accept late results, the async tool outcomes you deliver on a later request. The only signal is the 404 with `error_code` `thread_not_found` on the continue request, and that error doesn't state its cause, so a thread that refuses late results looks the same as an expired one.

On some threads the error is also recurring: each request that carries a later result gets it again. Treat the 404 as a normal branch in your code, and recover by replaying the whole conversation, result included, in a new create request.